**The legacy `.exe` install after `.msix` provisioning**

The legacy `.exe` install of Claude Desktop on Windows stays on a device even after an administrator provisions the `.msix` package, because provisioning does not remove it. This matters for Claude Desktop on third-party (3P), the app configured for third-party inference. The legacy install has no virtual machine, so users who open it get only tasks without the virtual machine, which limits what Claude can do with files and tools on the device. The legacy install should be removed for each affected user.